**Message Batches in the Claude API Ruby SDK: the life of a batch**

A Message Batch is a group of message requests submitted to the Claude API together, with the results collected later. In the Ruby SDK, the work starts with `client.messages.batches.create`, which takes a `requests:` array. Every element has two keys: a `custom_id` that labels the request, and a `params` hash that holds the message parameters, such as the model, the token limit and the conversation.

```ruby
batch = client.messages.batches.create(
  requests: [{
    custom_id: "request-1",
    params: {
      model: :"claude-opus-5-6",
      max_tokens: 16000,
      messages: [{ role: "user", content: "Summarize climate change impacts" }]
    }
  }]
)
puts "Created #{batch.id}"
```

Processing can take up to 24 hours. For that reason the program should store `batch.id` as soon as the call returns, because checking on the batch and reading its output both need that ID.

Waiting is done by polling. The program retrieves the batch, looks at `processing_status`, and sleeps for a minute between checks until the status is the Symbol `:ended`:

```ruby
sleep 60 until client.messages.batches.retrieve(batch.id).processing_status == :ended
```

Once the batch has ended, its output is read through `client.messages.batches.results_streaming(batch.id)`. The Ruby SDK has no `batches.results` method, so `results_streaming` is the call to use. Entries arrive in any order, which is where the label chosen at creation pays off: each entry exposes `entry.custom_id`, and the program uses that value to tie a result to the request that produced it.